**Trading memory freshness against request volume**

A self-hosted Claude Managed Agents (beta) worker syncs memory stores on a 15 s interval unless told otherwise, and 5 s is as low as the setting goes. Syncing more often means fresher memory in the sandbox but more requests to the memory store. To adjust it on `EnvironmentWorker`, give a duration to `MemorySyncInterval` in Go, a millisecond count to `memorySyncIntervalMs` in TypeScript, or a number of seconds to `memory_sync_interval` in Python.